**Q: Colorblind dev here. Does Claude Code have a palette I can actually tell apart?**

It has two colorblind-friendly themes, `dark-daltonized` and `light-daltonized`. The `theme` setting controls Claude Code's interface colors, so you can name one of them in your settings:

```json
{
  "theme": "dark-daltonized"
}
```

If you would rather not edit a file, run the `/theme` command inside Claude Code and pick a theme there. You don't need screen reader mode for this. That mode is a separate opt-in feature, which replaces the visual interface with plain text for screen readers.